**A limit window that vanishes from a Claude Code status line**

Once a limit window's `resets_at` time has passed, Claude Code removes that window from the status line JSON, and each window can be absent while the others remain. The windows are `five_hour`, `seven_day` and `spend_limit`, all with `used_percentage` and `resets_at`. The spend window needs v2.1.251 or later and may add `used_usd`, `limit_usd` and `period` (such as `"monthly"`) when Claude Code and the gateway both run v2.1.284 or later. They sit in `rate_limits`, sent after the first API response to Pro, Max and Ultra subscribers or gateway users with a spend limit.

```bash
jq -r '.rate_limits.seven_day.used_percentage // empty'
```